**Upload rejected: organization plugins**

A rejected upload to an organization plugin marketplace in Claude (Team and Enterprise plans) has three common causes. The file exceeds 200 MB, the file isn't a valid ZIP, or the marketplace has reached its 1000-plugin limit. Check the size and format, and remove unused plugins if the marketplace is full. When skill and plugin scanning is on, a plugin can also be rejected because it was flagged for malicious content. In that case, review the reason, fix the issue, and upload again.